**Q: I barely touched the API credits from my annual Claude Ultra plan this month. Do they pile up, and when does the next batch land?**

They don't accumulate. Claude API credits included with Max, Ultra, and Team plans have no rollover, so any unused amount expires. On an annual plan such as yours, credits both arrive and expire on a monthly schedule.

For plans that aren't annual, the billing cycle sets the timing. New credits show up each cycle soon after the plan payment has been processed, and leftovers expire when that cycle ends. The Claude Console's Billing page lists the expiry date of your current credits under **Promotional credits**.